To control which services Claude can contact over the network in Claude Tag, an administrator names the hosts and chooses whether requests to them are allowed or blocked. The object that records this choice is called a domain entry, and it is added to a Claude Tag Bundle. Claude Enterprise organizations, and no others, can manage such entries with the beta Claude Tag API.